**Which attestations and which roles get the load message**

On the Security posture page in claude.ai, "This attestation may have a comment that couldn't be loaded." is not limited to attestations that have a comment. It appears on every attestation, with a comment or without one. Role plays no part in it, so an Owner might get the message as well as any other member.